An online furniture shop keeps its storefront and its server code in separate GitHub projects. Renaming one order field touches both, so the developer has been running two agent jobs and copying findings between them by hand.

One Claude Managed Agents session can mount several GitHub repositories, which puts both codebases in the same session. Each repository is its own session resource with its own URL, mount path and authorization token. In the Java SDK, where Managed Agents lives under `client.beta()`, the two resources are described like this:

```java
var resources = List.of(
    SessionCreateParams.Resource.ofGitHubRepository(BetaManagedAgentsGitHubRepositoryResourceParams.builder()
        .url("https://github.com/org/frontend")
        .mountPath("/workspace/frontend")
        .authorizationToken("ghp_your_github_token")
        .build()),
    SessionCreateParams.Resource.ofGitHubRepository(BetaManagedAgentsGitHubRepositoryResourceParams.builder()
        .url("https://github.com/org/backend")
        .mountPath("/workspace/backend")
        .authorizationToken("ghp_your_github_token")
        .build()));
```

The storefront lands at `/workspace/frontend` and the server code at `/workspace/backend`. Both entries here use the same placeholder token, but the token is set on each entry individually.